The geographic region where an Anthropic Workspace stores its data cannot change once the Workspace is created, and "us" is the single available value; Terraform reports it as `workspace_geo`. Requests that leave out the inference geo parameter get `default_inference_geo`, either "global" or "us". The permitted geos are listed in `allowed_inference_geos`, where a Workspace that allows every geo shows the API's "unrestricted" as a list with one element:

```hcl
["unrestricted"]
```

All three fields sit under `data_residency` in the Anthropic Terraform provider's `anthropic_beta_workspaces` data source.